Only adding to a conversation's history, and never rewriting it, keeps the prompt cache warm and suits Claude Mythos 5.2, which checks for edits to earlier turns. An application that assembles its own `messages` array should test for such edits using `claude-mythos-5-2` and resolve each `prefix_binding_mismatch` entry that turns up. Two more duties apply. Every `thinking` block goes back exactly as received on each turn, and an empty block is no exception. When a response is declined, shown by `stop_reason: "refusal"`, the code inspects `stop_details.category` ahead of any content.